A freelance web developer starts Claude Code with `claude --cloud`. For one client project he wants to be sure that the repository on his laptop is packaged up and sent along when he runs that command.

`CCR_FORCE_BUNDLE` does this. Set to `1`, it forces `claude --cloud` to bundle and upload the local repository:

```bash
export CCR_FORCE_BUNDLE="1"
claude --cloud
```

The variable requires feature-flag fetching. Some Claude Code environment variables turn feature-flag fetching off, so if the setting seems to have no effect, he should check whether one of those is set. Because he exported it in the shell, it lasts only for that terminal session, which suits a single project. Placing it under the `env` key of a `settings.json` file would apply it every time `claude` runs.